**The `bashEditDiffEnabled` setting in Claude Code**

`bashEditDiffEnabled` controls whether Claude Code records the files that a Bash command changes in a Git repository, which `PostToolUse` hooks receive in `tool_response.bashEditDiff` (public beta, v2.1.269 or later). When the setting turns recording on, changes are recorded in every permission mode. Setting it to `false` turns recording off. Otherwise, Claude Code records changes only in auto mode and `bypassPermissions` mode, and only when Claude Code directs Claude to edit files through Bash.